**`/apps/chat/projects` rejects my product grouping**

*I wrote one helper that adds `group_by[]=product` to every Claude organization analytics call. It works for connectors, but the projects request gets rejected. Would a filter work instead?*

A filter is rejected as well. The `/apps/chat/projects` endpoint does not support the product dimension at all, so a `product` entry in either `group_by[]` or `filter[]` is refused there. Have your helper leave `product` out for that endpoint.

Your connectors call succeeds because the beta Get Connector Usage endpoint for Claude Enterprise, `GET /v1/organizations/analytics/connectors`, supports `product` both for grouping, where it labels each row with the product behind its activity, and for filtering, as in `filter[]=product:chat`.